Every test is green for a running-coach app on Claude Sonnet 5 that deletes week-old workout lookups from its chat history. The developer takes this as evidence that the code is ready for Claude Sonnet 5.6.

Those results say nothing about the new model. Claude Sonnet 5.6 runs a prefix check: when a thinking block is sent back, the system prompt, tools and earlier messages must be unchanged, or the request gets a 400 error by default. Claude Sonnet 5 doesn't run that check, and neither do Sonnet 4.6, Sonnet 4.5, Sonnet 4 or Haiku 4.5. Claude Sonnet 5.5 and Claude Haiku 5.5 aren't reliable stand-ins either, since they might accept a request that Sonnet 5.6 refuses.

Before switching, the developer should stop deleting old turns so that conversations only grow at the end, and then test on Claude Sonnet 5.6 itself, outside a batch.